A manufacturing quoting app sends Claude Sonnet 5.5 two kinds of images: crowded production charts and technical drawings of machined parts. Answers keep missing small details, and the developer has been cutting images into pieces by hand before uploading them.

The model can do that work if it has tools to crop, zoom, or run code on the image. With such tools, Claude Sonnet 5.5 reads dense charts and technical drawings markedly more accurately. The crop tool recipe at https://platform.claude.com/cookbook/multimodal-crop-tool has a working tool definition.

How much the tools help depends on effort, the setting that controls how much the model thinks. On charts they help at every level. Technical drawings benefit only from `high` effort up, with the largest gains at `xhigh` and `max`. The app's drawing requests therefore need at least `high` for the tools to pay off.